Each batch sent to the Claude API's Message Batches API, the feature that processes Messages API requests asynchronously, may hold up to 100,000 requests or 256 MB. One cap counts requests and the other measures size, and both apply. A workload that goes over either figure does not fit in a single batch, even when it stays under the other.